Web search on the Anthropic API is a tool that Anthropic introduced on May 7, 2025. It gives Claude access to current information from across the web. Anthropic presented it as a way for developers to build Claude-powered applications and agents that deliver up-to-date insights, adding current, real-world data to the knowledge Claude already has.